**Three kinds of bad news from Claude API tool search**

The tool search tool lets Claude find tools marked `defer_loading: true` and load them on demand. When it seems to go wrong, the outcome falls into one of three categories, and only two of them are errors.

**The request is refused (HTTP 400).** These errors keep the API from processing the request, and they have type `invalid_request_error`. One arises when nothing is left to load up front: "At least one tool must have defer_loading=false. All tools cannot be deferred." It happens when the flag is on every tool, the search tool included, and removing the flag from the search tool fixes it. Another arises when a `tool_reference`, a block naming a discovered tool, points to something absent from `tools`: "Tool reference 'unknown_tool' not found in available tools". Supply a full definition for each discoverable tool.

**The search fails while running (HTTP 200).** Here the status code shows success and the body holds the failure. A `tool_search_tool_result` block has content of type `tool_search_tool_result_error`, with an `error_code` and an `error_message`.

| `error_code` | Meaning |
|---|---|
| `invalid_tool_input` | Bad search input, such as a malformed regex or a pattern beyond 200 characters |
| `unavailable` | The search couldn't run, for example after a timeout or service unavailability |
| `too_many_requests` | The rate limit for tool search operations was exceeded |
| `execution_time_exceeded` | Defined by the API but not returned by tool search |

Timeouts therefore show up as `unavailable`.

**The search succeeds with no matches.** The content type is `tool_search_tool_search_result` and `tool_references` is an empty array. No error is raised.